`meeting-notes` is the sample plugin that serves as the minimal template in `example-plugins.md`, a reference file of the create-cowork-plugin skill in Anthropic's knowledge-work-plugins repository. It has one skill, also named `meeting-notes`, and no other components. Its manifest describes it as "Generate structured meeting notes from transcripts". The whole plugin consists of three files:

```
.claude-plugin/plugin.json
skills/meeting-notes/SKILL.md
README.md
```